**The `refusal` stop reason**

In the Claude Messages API, `stop_reason: "refusal"` means that Claude declined to generate a response. Safety classifiers return this value in a normal HTTP 200 response, so it does not arrive as an error. An application detects it by reading the `stop_reason` field, as this Anthropic Python SDK example does:

```python
client = anthropic.Anthropic()
response = client.messages.create(
    model="claude-opus-5-6",
    max_tokens=1024,
    messages=[{"role": "user", "content": "[Unsafe request]"}],
)

if response.stop_reason == "refusal":
    print("Claude was unable to process this request")
```